**How to handle long sessions in a commerce-agents deployment**

These steps follow the commerce-prompt-caching skill for the reference shopping and merchant agents in anthropics/commerce-agents.

1. **Keep the history append-only.** The agent loops never edit or drop an earlier message. Models that sign their thinking blocks require an unchanged history, and an unchanged history also keeps the messages span a cache read. Per-request context is appended as a message for related reasons: in the static system block or tool list it would break those spans on every request and invalidate signed thinking blocks, whereas as a message it lets each turn read the whole prior conversation from cache.

2. **Do not trim tool results on the client.** Removing old tool results yourself would invalidate every thinking block that comes later and break the messages span.

3. **Know the default limit.** A session runs on the model's context window. A turn that goes past it ends with a notice, `reply_notice` in `commerce_common/turn.py`.

4. **Turn on server-side clearing if sessions run long.** Set `clear_tool_results_above_tokens` in `commerce_common/config.py`. It defaults to 0 because the feature is in beta. Once input passes that many tokens, the API clears the oldest tool results from its own copy of the conversation. The stored history and its thinking blocks are not touched. The request side is `context_management_request_fields`, and `docs/deployment.md` gives the header and the platforms.

5. **Pick a high trigger.** Every clearing forces the messages after the cleared results to be re-read instead of served from cache. For that reason the skill places the trigger near the API's default of 100,000.

The write gates work the same with or without clearing, because provenance lives on the session state.